Error handling for a Claude Enterprise client that uploads plugin marketplace `.zip` files for checking needs to cover two groups of failures. The first group is the general HTTP errors, which every method can produce. The second is a pair of endpoint-specific codes: a 400 labelled `unsupported_charset` and a 403 labelled `sandbox_egress_restricted`. That pair belongs to Validate Plugin Marketplace Archive, reached at `POST /v1/organizations/plugin_marketplaces/validate_archive`. It is part of the Plugins API, which Claude Platform (Claude Console) organizations and HIPAA-readiness organizations cannot use.